**The parametric check in design-space-explore**

The parametric check is a step in the design-space-explore skill of Anthropic's Claude for Manufacturing plugin. It examines the CAD model before any design variants are generated, not after. Its job is to establish whether the model can actually do what the engineer is about to ask of it. Every other part of the skill assumes that capability, and the parametric check is the step that tests the assumption.